**`dismissed` in the feed, `denied` in the API**

`dismissed` is the `decision` value that `admin_connector_request_resolved`, an activity in the Compliance API's Activity Feed, uses when a key or an owner denies a connector request. Claude Enterprise's beta Connectors API labels the status `denied`. A key's approval logs `decision` as `approved`. The field `resolved_count` gives the number of waiting members that the decision answered. Block changes reuse these values: setting a block also logs `dismissed`, and removing one alone logs `approved` with a count of `0`.